A string buffer that collects JSON fragments, followed by a parsing step, is code that a Ruby developer can skip when streaming tool calls from the Claude API. The fragments do arrive, in the `partial_json` of `Anthropic::Streaming::InputJsonEvent` events, but the Anthropic Ruby SDK also keeps the parsed result in the accumulated message. After a stream created with `tools:` finishes, go through `stream.accumulated_message.content`, keep the blocks of type `:tool_use`, and read `block.input`.

```ruby
inputs = stream.accumulated_message.content
  .select { |block| block.type == :tool_use }
  .map { |block| block.input }
```